**Q: As a nurse reviewer, I don't want a bare verdict. If I open the Prior Authorization Review skill's audit report, can I see why a particular policy requirement was marked the way it was?**

A: The Criterion-by-Criterion Evaluation part of the audit justification document is built for that. For every coverage criterion, the Prior Authorization Review skill (anthropics/healthcare) has Claude write five things: the text of the specific policy requirement, its status (MET, NOT_MET or INSUFFICIENT) with a visual indicator, a confidence percentage, the Supporting Evidence as a numbered list of specific clinical facts from the documentation, and a Clinical Rationale explaining why the criterion was met, not met or insufficient. You will find it third in `outputs/audit_justification.md`, after the Executive Summary and the Medical Necessity Assessment.